**Q: Supply logistics: what does the FDA Clinical Protocol Template in anthropics/healthcare expect, and must all the detail sit in the protocol itself?**

Section 6.2.1, Acquisition and accountability, of the template in Anthropic's clinical-trial-protocol skill asks you to state how the study intervention and control product will be provided to the investigator. It also asks for plans on how and by whom the study intervention will be distributed, including participation of a drug repository or pharmacy, and plans for disposal of expired product or return of unused product. Not every detail has to be in the protocol: detailed information may be provided in a manual of procedures (MOP) or a separate standard operating procedure (SOP).